**Q: My token is valid and unexpired, yet my Python MCP server answers 403 rather than 401. What's going on?**

Look at the token's scopes. In the Model Context Protocol (MCP) Python SDK, a token that lacks one of the scopes listed under `required_scopes` in `AuthSettings` gets a `403` challenge. With this setting, for instance, a token without `mcp:tools` is refused that way:

```python
"required_scopes": ["mcp:tools"],
```

A `401` is a different case: it results from your verifier's `verify_token` method returning `None`. Be aware that the Python SDK doesn't include `scope` in its challenges. After a `403`, some clients request only the scopes they already have, so step-up authorization might not obtain the missing one.